**Self-hosted Agent Proxy: work in other environments**

The self-hosted Agent Proxy (public beta) sits between Claude Code sessions in a self-hosted environment and the services they call. One of its limits concerns work that leaves the environment: Anthropic refuses some built-in session tool calls that send work outside the session's environment. Starting a session in an Anthropic-hosted environment is an example of such a call.